Anyone running a high-stakes compliance review with Anthropic's Claude for Financial Advisors plugin is told to confirm the rules against current SEC guidance, specifically the Marketing Rule FAQ on sec.gov and the Risk Alerts from the Division of Examinations. That caution accompanies the reference document used by the plugin's compliance skill, which captures the rules as they stood in July 2026. The document is titled "SEC Compliance Checklist for Client-Facing Content", and its path within the plugin's repository is `skills/compliance/references/sec-compliance-checklist.md`.